**Progress update text without a beta header**

A developer may want to read Claude's notes ahead of tool calls without sending the `thinking-display-updates-2026-08-18` beta that `display: "updates"` requires. Claude Sonnet 5.5 offers a route in the Claude API: responses come back without reasoning blocks, and each `thinking` block with text in it can be treated as a progress update. The thinking setting that produces this behavior on Claude Sonnet 5.5 is `type: "between_tools"`.